When someone rolls a Claude Design project's working tree back to a previously saved version, the files of that version replace the current ones, and the Compliance API logs `design_project_version_restored`. An update to the project's metadata has a different type, `design_project_updated`. A new project appears as `design_project_created`, and a deleted one as `design_project_deleted`. For Cowork, an update to a session is listed as `cowork_session_updated`. Each of these five names is a valid value for the `activity_types[]` query parameter of `GET /v1/compliance/activities`.

```
GET /v1/compliance/activities?activity_types[]=design_project_version_restored
```